A sales-tool developer has a JSON description of a lead record and wants Claude's reply to match it. She knows what the record looks like but not where in her Messages API call the description belongs.

Structured outputs, which make Claude's response follow a JSON schema, read it from `output_config.format`. That object takes two keys: `type`, set to `"json_schema"`, and `schema`, which holds the raw schema. A full request body looks like this:

```json
{
  "model": "claude-opus-5-6",
  "max_tokens": 1024,
  "messages": [
    {"role": "user", "content": "Extract the lead: Maria Lopez wants a demo on Friday."}
  ],
  "output_config": {
    "format": {
      "type": "json_schema",
      "schema": {
        "type": "object",
        "properties": {
          "name": {"type": "string"},
          "demo_requested": {"type": "boolean"}
        },
        "required": ["name", "demo_requested"],
        "additionalProperties": false
      }
    }
  }
}
```

`output_config` sits at the top level of the body, beside `model` and `messages`, and she posts the body to `https://api.anthropic.com/v1/messages`.